**What does `server.id_marker` do?**

It decides what follows the prefix in every ID that a self-hosted Claude Managed Agents server creates. With the default, `local`, a session ID looks like `sesn_local_01…`. With `none`, the marker is dropped and you get `sesn_01…`, the same form that the hosted service uses. To switch, put this in the server's YAML settings file and restart the servers:

```yaml
server:
  id_marker: none
```

The matching environment variable is `CMA_SERVER__ID_MARKER`, and a variable overrides the file. If IDs still carry `local` after the change, check the startup log, which lists the settings that you set along with where each value came from.